**How Claude Tag carries knowledge from one thread to the next**

A team's preferences, its conventions, the owner of each area, and the corrections people make are all things that should outlast the thread where they came up. Claude Tag preserves them by writing them down without being asked, whenever it judges that the lesson applies beyond the present conversation. Any channel participant can also have an entry added, fixed, or taken out by asking Claude. These entries are called memory notes, and together they form the memory that Claude draws on in later threads.